**Relying on default thinking with Claude Opus 4.8 as a fallback**

Defaults belong to the model that answers. A request that omits `thinking`, gets refused and is then retried on Claude Opus 4.8 receives that model's default behavior, an answer without thinking. The retry comes from the beta client-side refusal fallback middleware in the Claude SDKs, and the remedy goes in your original request:

```json
"thinking": {"type": "adaptive"}
```